The debug console of a pottery studio's glaze supply agent prints a "Thinking:" label for every reasoning block it meets. The developer wants that label to appear only when text follows it, and wants tool calls and answers printed by the same loop.

With interleaved thinking on the Messages API, a model such as Claude Opus 5.6 can think between tool calls, so a response can mix block types. A Python `match` on `block.type` sorts them. The guard `if block.thinking` skips any thinking block whose text is empty. A `"tool_use"` block is reported through `block.name`, and a `"text"` block through `block.text`.

```python
for block in response.content:
    match block.type:
        case "thinking" if block.thinking:
            print(f"Thinking: {block.thinking}")
        case "tool_use":
            print(f"Tool call: {block.name}")
        case "text":
            print(block.text)
```

To read the reasoning, send `thinking={"type": "adaptive", "display": "summarized"}` in the request.